A misspelled profile name does not make the Anthropic SDK fall back to other credentials. If `staging-profile` is requested and `configs/staging-profile.json` is absent from the SDK's configuration directory, the result is an error, even when the Workload Identity Federation environment variables are all set. When the file does exist, that named configuration profile is loaded in preference to those federation variables. The setting that requests a profile by name in this way is the environment variable `ANTHROPIC_PROFILE`.